An indie film budgeting tool runs one conversation in two stages on two models, Claude Opus 5.6 and Claude Fable 5.2. The developer wants the second stage to inherit the first stage's working-out and figures the order makes no difference.

Order decides it. When a conversation goes from Claude Fable 5.2 or Claude Mythos 5.2 to Claude Opus 5.6, their reasoning is kept; Claude Opus 5.6 is the one model outside that pair for which the API doesn't drop it. In the opposite direction, from Claude Opus 5.6 into Claude Fable 5.2 or Claude Mythos 5.2, the reasoning is dropped.

For continuity, the tool should run Claude Fable 5.2 first and Claude Opus 5.6 second. With the reverse order, the Claude API drops the unreadable thinking blocks, leaves them unbilled, and the request still succeeds.